**Q: Template tools in the Brevo plugin for Claude?**

There are four: `templates_get_smtp_templates`, `templates_get_smtp_template`, `templates_create_smtp_template` and `templates_send_test_template`. All start with the prefix `templates_`. Three of them include `smtp` in the name, while the test-sending tool does not. The Brevo listing in the Claude marketplace says that Claude can generate HTML email templates and that they are saved directly to your Brevo account for your review. Of the plugin's 21 listed tools, `templates_send_test_template` is the only one with "send" as its verb; the listing separately states that Claude will never send or schedule email campaigns.